The `summarize-channel` command, found in the partner-built Slack plugin in anthropics/knowledge-work-plugins, has Claude use three Slack tools in order before writing a summary:

1. `slack_search_channels` finds the channel ID for the channel name.
2. `slack_read_channel` reads the channel's recent messages.
3. `slack_read_thread` reads the contents of threads that have replies.

The summary of the channel's recent activity is produced after these three steps.